**Submitting and listing batch Scribe jobs in Zoom AI Services**

Starting a batch Scribe job in the Zoom AI Services API takes a POST request, summarized as "Submit Batch Scribe Job":

```
POST /aiservices/scribe/jobs
```

Seeing the batch jobs takes a GET request to the same path, summarized as "List Batch Jobs":

```
GET /aiservices/scribe/jobs
```

In the endpoint inventory of the Zoom plugin, a partner-built Claude plugin in Anthropic's knowledge-work-plugins repository, the first carries the operation ID `submitBatchAsr` and the second `listBatchJobs`.